A client emails Beatrix, a management consultant, a brief as an attachment, with three extra requests in the body of the message. Her habit is to save the file, open the firm's memo template, and keep the email in a second window so she remembers what was asked.

Claude for Microsoft 365, the add-in inside Word, Excel, PowerPoint and Outlook, can make that move for her. In Outlook she asks:

```
Open the brief in Word and start the memo from our firm template.
```

Word launches with the attachment open and the email thread already loaded in the sidebar. Because the conversation carries its context from Outlook into Word, Claude already knows what the sender asked for, and Beatrix does not have to restate the client's requests before drafting begins.